What can a rule event in the Activity Feed say about a Claude Tag domain entry? Its hosts are in `hosts`, and its ports and methods are in `ports` and `methods`, where empty means all. A cut list sets `hosts_truncated` or `ports_truncated` to `true`. The number of path patterns is in `path_pattern_count`. Whether the entry allows, blocks or requires approval is in `action`. Details such as `hosts` and `methods` are left empty if the organization has a customer-managed encryption key or couldn't be checked for one. The Claude Tag API (beta) is for Claude Enterprise organizations only.